Who owns a dataset, whether it is certified, how sensitive it is and which policy applies are all questions that can be asked ahead of running a query. A Claude marketplace plugin checks these four points and adds guidance on safe usage, basing that guidance on metadata from the catalog, before querying any data. That plugin is Informatica, built for Informatica Intelligent Data Management Cloud.